**`invalid or malformed` and the rule against editing tokens**

```text
fallback_credit_token: invalid or malformed
```

The Claude API returns this 400 `invalid_request_error` when the credit token on a retry was changed or cut off. The token comes from a refusal under fallback credit, the beta (`fallback-credit-2026-07-01`) for retrying on another model without paying to cache the conversation twice. It has to be passed back unmodified. To recover, send the token exactly as it was received, or retry the request without it.